Cost projections in the model × effort walk estimate what an untested combination of Claude model tier and effort level would cost, which decides whether it gets probed or pruned against the incumbent's cost. They should never come from priors alone; the proper basis is the tier's token prices times a measured token profile. Early projections in one measured program ran about 2× optimistic, and optimistic projections under-prune the search.